Suppose two teams each publish a Claude Code plugin marketplace and both call it `my-marketplace`. A developer who wants plugins from both can't keep the two registered at once, because Claude Code allows a user a single registered marketplace for any given name. The value that collides is the `name` field in each team's `marketplace.json`, the file that defines a marketplace.